When a video starts from only one picture, an image-to-video model can look like the easier route. The QuickDesign skill rejects that argument. Passing one `--reference-image` to Seedance 2.0 reference-to-video (`seedance-2.0-r2v`) is handled cleanly and, for the user, behaves just as `--image` does on the image-to-video model. For that reason the skill holds that simplicity is in no scenario enough to justify quietly switching from R2V to `seedance-2.0-i2v`.